Amazon Bedrock, Amazon Bedrock (bedrock-runtime) and Claude Platform on AWS all offer Claude Haiku 4.5, and each of the three uses its own model ID:

```
Amazon Bedrock:                    anthropic.claude-haiku-4-5
Amazon Bedrock (bedrock-runtime):  global.anthropic.claude-haiku-4-5-20251001-v1:0
Claude Platform on AWS:            claude-haiku-4-5
```

The two Bedrock IDs contain `anthropic.` ahead of the model name, whereas the Claude Platform on AWS ID has no prefix. Only the `bedrock-runtime` ID includes the `20251001` snapshot marker.